**I wrote a little launcher that starts Claude Code for my team, and it has its own command for resuming. Can the hint shown on exit mention mine?**

It can, starting with Claude Code 2.1.323. That release added `CLAUDE_CODE_RESUME_HINT_COMMAND`, a variable intended for a program that starts Claude Code. When your launcher sets it, the exit hint names your program's own resume command.

So have the launcher set `CLAUDE_CODE_RESUME_HINT_COMMAND` when it starts Claude Code. Your teammates then see the launcher's command in the exit hint, which sends them back through your program when they want to resume a session.